A nonprofit director spends a morning having Claude draft a long annual report in Claude Docs, pulling from several files and connected apps. By lunchtime she notices that more of her plan's allowance is gone than after an ordinary morning of chatting, and she wonders whether documents are tracked apart from everything else.

Claude Docs counts toward her plan's usage limits, like the rest of her work with Claude. The size of the request matters: larger ones, such as drafting a long doc from several sources, use more of the limit than a typical message does. Her annual report is exactly that kind of request, which explains the faster drop.

When she plans her day, she should expect a big multi-source draft in Claude Docs to take a larger share of the same limit that her conversations draw on.